**Same product name, two managers, two PHP classes**

Google or Anthropic can be the manager named after "Claude Models on Google Cloud", and those two words in parentheses change the PHP code. For (Anthropic managed), the Anthropic PHP SDK provides a beta class called `Anthropic\GoogleCloud\Client`. For (Google managed), the class name does not contain the word Google at all: it is `Anthropic\Vertex\Client`, and an instance is obtained by calling `::fromEnvironment()` on it.